**Worked example: auditing callers of an EFS bucket and key on AWS**

An engineer runs an Enterprise Frontier Safeguards (EFS) workspace on Claude Platform. EFS is in beta. The workspace uses an Amazon S3 bucket located outside `us-east-2`, set up with a Claude Console setup file, and a customer-managed encryption key whose audit log is in AWS CloudTrail. She wants to know who reaches these resources, and her own logs hold the answer.

**The bucket.** She opens **Event history** in AWS CloudTrail and selects `us-east-2`, which is where to look even though the bucket sits elsewhere. She reviews the `AssumeRole` calls into the IAM roles that the setup created. Each one should come from the Anthropic AWS account named in her setup file. Setup files from the Claude Console name account `804820989669`, so she compares every call against that number.

**The key.** The key has already taken effect, so its audit log includes calls from Anthropic. The calls don't line up one to one with her API requests. That is normal, because the log doesn't show a call for each request. Setting aside her own team's activity, she checks the remaining calls against the identity that the setup page for her key's service names. In CloudTrail, that identity has two marks:

| Field | Expected value |
| --- | --- |
| `userIdentity.accountId` | `915198916910` |
| `userIdentity.principalId` | ends in `:anthropic-cmek` |

**The outcome.** All entries match. Had she found another caller on either resource, her next step would have been to contact the Anthropic account team.